# Decision guide: Claude Tag stopped, so do you wait or raise the limit?

Claude Tag, Claude in Slack, has two kinds of limit that can interrupt a request, and each needs a different response.

- The **spend limit** is the monthly cap on what the organization is charged. It has no effect on Claude's speed.
- **Throughput limits** restrict how quickly threads can be started and messages delivered. An organization with many busy channels can run into one while it is far below its spend limit.

Read Claude's reply in the thread to tell which one applies.

**The reply says the spend limit is reached.** Claude has stopped and told the requester that it couldn't finish. Ask an admin to raise the limit at `claude.ai/admin-settings/usage/claude-tag`.

**The reply mentions the session rate limit, or says Claude is rate limited delivering a message.** This is a throughput limit. The reply names a short wait, typically a few seconds. Let it pass and send the message again. A higher spend limit won't clear it. If it happens often across the organization, contact your account team.

## Which activity used budget?

A request that was rate limited spends nothing. Reading a channel or group DM costs nothing either, and neither does Claude's decision about whether to reply or a short answer drawn from what it already knows. None of those three counts toward any limit. A working session that Claude starts from a channel does count: it is channel work, billed to the organization's usage balance.